**I never took Cyber Level 1, but I use Claude for security work already. My understanding is that I can still go straight to Level 2. Is that so?**

Yes. Anthropic's "Claude for Security Leaders, Level 2" workshop is meant for people who have either finished Cyber Level 1 or already use Claude for security work, so your existing experience fits the second description. Anthropic names one more condition alongside that background: you have a backlog, a scanner or a release process that you want Claude to help with. Any one of those three matches what the workshop describes.